`headersHelperArgs` passes arguments to the headers helper script of a Claude Desktop on 3P `managedMcpServers` entry, but an app version that does not know this setting passes none. A script that depends on an argument should therefore fail when the argument is missing.

```sh
#!/bin/sh
if [ -z "$1" ]; then
  exit 1
fi
printf '{"X-Tenant": "%s"}\n' "$1"
```